AIG is a global insurance organization and the subject of an Anthropic customer case study titled "Reinventing commercial underwriting." Its clients are both businesses and individuals, located in over 200 countries and jurisdictions, and AIG helps them protect their assets and manage risks. Anthropic's case study, which calls AIG a leading global insurance organization, covers the company's use of Claude in commercial underwriting and in claims.